One small edit changed how a ski-resort ticketing assistant's alert receiver behaves. It was registered long before the team brought its own encryption key, and last week someone reworded its description. Today Anthropic can't use the key, and fetching the receiver returns a `500`.

The receiver is an organization webhook endpoint, part of a Claude API beta. When the default workspace uses a customer-managed encryption key, any update encrypts the endpoint's `name` and `description` with that key. A single encrypted value is enough: from that point, the endpoint depends on the key. While Anthropic can't use the key, deliveries fail, and so do requests that need it, usually with a `500` error.

The remedy is to make the key usable again. Deliveries then resume, but Anthropic doesn't resend the events that it dropped, so the team has to catch up on them.